**Latency rules override hill-climb rules in a conflict**

The latency-optimization rules take priority whenever an eval hill-climb on a Claude-powered app has lower latency as its goal and the two rule sets disagree. The quality bar the user set for the latency work replaces the loop's "within noise of baseline" standard, and the two coincide only if the user gave no bar. The tasks set aside by the latency work and its final re-run also apply. Timed runs use a fixed concurrency, not a maxed-out one.